Two IDs are needed to stop one agent's thread from Python in Claude Managed Agents (beta), and they go in different places. The session's ID is passed first, as a positional argument, while the thread's ID is a key in the `user.interrupt` event itself. The interrupt is sent through the session's events API, with `client.beta.sessions.events.send`:

```python
interrupt = {"type": "user.interrupt", "session_thread_id": thread.id}
client.beta.sessions.events.send(session.id, events=[interrupt])
```

Keep the `session_thread_id` key, because an interrupt lacking it hits all threads that are not archived, including the primary.